chatbot-nodejs-quickstart is the Zoom Team Chat sample that the Zoom plugin for Claude recommends to beginners. Its sample selection guide says to choose it if you are new to Zoom chatbots, want a tutorial series, or need step-by-step guidance. The sample is written in Node.js and is described as an official tutorial series of 9 episodes running from setup to advanced features.